**`client.Beta.Sessions.Resources.List` (Anthropic Go SDK, beta)**

`client.Beta.Sessions.Resources.List` returns the resources that belong to one session. In the Anthropic Go SDK it accepts a context, a `sessionID` string and an `anthropic.BetaSessionResourceListParams` struct, then issues GET /v1/sessions/{session_id}/resources. The value that comes back is a `*pagination.PageCursor[anthropic.BetaManagedAgentsSessionResourceUnion]`, a paginated result whose elements use a union type, plus an error. The method sits under `client.Beta`, so it is part of the SDK's beta surface.

```go
// params is an anthropic.BetaSessionResourceListParams value
page, err := client.Beta.Sessions.Resources.List(ctx, sessionID, params)
```